The Salesforce MCP Server, as described in its Claude marketplace listing, gives teams secure access to Customer 360 data and to Salesforce capabilities without requiring them to leave the chat. The listing adds that this access honors Salesforce security, permissions and governance. The server is offered in the marketplace on claude.com as the Salesforce connector.